An infrastructure administrator at a university has been asked to provision "whatever the agent needs" so that Claude can investigate when a campus web service misbehaves. She needs a concrete list.

For the Stage 6 monitoring loop, in which a script watches a metric and invokes Claude when it leaves its normal range, Claude Academy's AI-native SDLC playbook names three pieces of infrastructure. One is a metrics store that the detection script can query, such as Prometheus, the CI system's API or an equivalent. Another is read access to the repository. The last is a way to run Claude without a person at the keyboard, and there are two options. Claude Code can run non-interactively in CI, or the Agent SDK can power a service that receives webhooks. If her existing monitoring stack already sends webhooks, the Agent SDK service matches that setup.